**Do I have to go back to the terminal every time I comment on my artifact?**

*I thought I had to paste the link into Claude Code again whenever I wanted it to look at new feedback. Is that still true?*

Not on Claude Code v2.1.228 or later. Once a session publishes an artifact (a live page on claude.ai), Claude Code watches it for comments. A comment you send to Claude, using the **Send to Claude** checkbox or an `@claude` mention, arrives in the session right away, and Claude can read the thread and answer unprompted.

The session's permission mode decides what happens next: Claude may reply directly, wait for your approval, or pause in plan mode. Before v2.1.326, watching comments also depends on feature-flag fetching being on.